**How to Pick the Primary Scaffold for a Below-Level ELA Task**

Anthropic's `k12-lesson-differentiation` skill, included with Claude for Teachers, directs Claude to choose a primary scaffold, the main support for below-level students, when it differentiates an English language arts (ELA) lesson. The procedure in the skill's ELA reference has four steps.

**1. Name the literacy task.** The choice depends on the task, not on the grade level. When a lesson spans multiple task types, choose for the task where below-level students most need support.

**2. Look the task up in the table.**

| Literacy task | Primary scaffold |
|---|---|
| Reading comprehension (narrative) | Story map: character / problem / event sequence / resolution |
| Reading comprehension (informational) | Main idea + evidence organizer |
| Argumentative / opinion writing | Claim–reason–evidence frame |
| Narrative writing | Story spine or structured story map |
| Informational / explanatory writing | Web organizer → paragraph frame |
| Text analysis (author's craft, structure) | Annotation guide + "The author does ______ to ______" frame |
| Compare/contrast (texts or characters) | T-chart or Venn with labeled categories |
| Vocabulary in context | Word map: definition / example / non-example / sentence |

**3. Apply the scaffold density cap afterward.** The cap limits embedded scaffolds, those printed on every task, to 1–2 per task. The primary scaffold is picked before the cap is applied.

**4. Test the result.** Ask whether the scaffold leaves the intellectual work to the student or performs the work for the student. Anything that performs the work is, in the reference's terms, not a scaffold.